**Finding which plugin caused an error**

Learning that a name is taken is more useful when the error also identifies the plugin involved. The Plugins API for Claude Enterprise can return this, in the standard Claude API error format:

```json
{"type": "error", "error": {"type": "invalid_request_error", "message": "...", "details": {"error_code": "plugin_name_taken", "plugin_id": "plugin_01Hq3vX8kZcN2mB7pR4tY9wL"}}, "request_id": "req_018EeWyXxfu5pfWkrYcMdjWG"}
```

Give support the `request_id` if you need help. Where one status has multiple causes handled differently, read `error.details.error_code`, plus `error.details.plugin_id` or `error.details.plugin_version_id` when the cause involves one.